**Which tools does the BoardWise MCP server expose? Exact names, please.**

BoardWise lists four tools on its Claude marketplace page:

- `get_board_guidance`
- `get_response_letter_guidance`
- `find_relevant_guide`
- `get_resources`

The server is read-only and educational, built for licensed professionals such as nurses, physicians, pharmacists, social workers, and CDL holders who face state licensing-board matters. Its listing says Claude can use BoardWise to look up jurisdiction-specific response deadlines, generate structured outlines for response letters, search its library of educational guides, and surface curated resources. All responses are general educational information, not legal advice.